**Q: Who provides the Westlaw Deep Research skill for Claude, and can anyone use it?**

Thomson Reuters is the provider, and access depends on a subscription. The skill, named `cocounsel-legal:deep-research`, belongs to the CoCounsel Legal plugin in the anthropics/claude-for-legal repository. Using it requires a CoCounsel Legal subscription, and the MCP connector must be enabled for your account. Both conditions apply.

The skill also lists a connected `cocounsel-legal` MCP server as a prerequisite. Claude is told to verify that this server is available before starting research and, if it is not connected, to inform you and stop. Entitlement or access questions go to cocounselsupport@tr.com.